Leon manages paid advertising for a meal-kit business. His director keeps asking about channel performance and about whether a source has reached saturation, so he checks whether a plugin for Claude has tools named for those topics.

Funnel, a cross-channel marketing analytics plugin in the Claude marketplace, lists four measurement tools that concern accounts, performance and saturation:

```
measurement_list_accounts_and_partitions
measurement_get_performance_report
measurement_list_performance_channels_and_sources
measurement_get_source_saturation_curve
```

The first names accounts and partitions, the middle two name performance, and the last names a saturation curve for a source. That final tool matches the director's saturation question by name. The listing offers no further description of these tools. They are four of the 13 Funnel tools that share the `measurement_` prefix.